**What arguments does the Ruby call for changing an existing Claude Managed Agents agent take? I want a new system prompt without making a second agent.**

Use `client.beta.agents.update`. The agent ID goes first as a positional argument, followed by the agent's `version` and the field you're changing as keywords:

```ruby
updated_agent = client.beta.agents.update(
  agent.id,
  version: agent.version,
  system_: "You are a helpful coding agent. Always write tests."
)
puts "New version: #{updated_agent.version}"
```

`agent` here is the object you got from `client.beta.agents.create`. The system prompt keyword is spelled `system_:` in the Ruby SDK, with the trailing underscore. Since an update that changes the agent creates a new version, read `version` on the returned object to learn which one you now have.